**Q: I assumed the 4D Framework was entirely about the back-and-forth inside a chat. Does any part of it cover whether I should be using AI for a job in the first place?**

Yes, the outer loop does. The 4D Framework for AI Fluency, from Claude Academy's AI Fluency for Builders course, splits its four competencies into two loops. The outer loop pairs Delegation with Diligence and guides the bigger decisions about when and how to use AI.

Delegation settles what AI handles and what you keep. Diligence means you fully own the final result, regardless of AI's role. The day-to-day exchange you have in mind is guided by the inner loop, which consists of Description and Discernment.